**`common_genes` in the DestVI workflow**

`common_genes` is the variable in which the scvi-tools skill of Anthropic's bio-research plugin stores the genes shared by the single-cell reference (`adata_sc`) and the spatial data (`adata_spatial`). It is computed by intersecting the `var_names` of the two AnnData objects, and both objects are then subset to it before training. DestVI requires this gene overlap between reference and spatial data.

```python
common_genes = adata_sc.var_names.intersection(adata_spatial.var_names)
print(f"Common genes: {len(common_genes)}")

adata_sc = adata_sc[:, common_genes].copy()
adata_spatial = adata_spatial[:, common_genes].copy()
```